A platform engineer reads in a project's release notes that a new feature is off unless someone turns it on. He concludes that attackers cannot touch it and moves on.

The Claude Security plugin's Default Attack Surface Reduction stage tells Claude not to draw that conclusion. While establishing its baseline, Claude is to determine what the default configuration actually enables from the code that sets the defaults, and not to trust changelogs or docs for it.

The stated reason is that "not enabled by default" in a changelog is a statement of configuration intent, not of reachability. The note records what the developers meant to happen. It does not show whether an attacker's input can still get to the feature's code in a default install, which is the question the stage is trying to answer.